The sync script at a wedding planning site stops fetching Claude Code usage whenever a batch looks short, a rule its author guessed at. The Claude Code Analytics API gives an explicit stop signal, `has_more`, and defines a three-step loop. Send the first request, with `limit` if you want a page size other than 20. While `has_more` is `true`, ask again with `page` set to the `next_page` cursor just returned. Finish when `has_more` is `false`.

In Python with the `requests` library:

```python
import os, requests

url = "https://api.anthropic.com/v1/organizations/usage_report/claude_code"
headers = {"anthropic-version": "2026-10-21",
           "x-api-key": os.environ["ANTHROPIC_ADMIN_KEY"]}
params = {"starting_at": "2025-09-08", "limit": 100}
records = []
while True:
    body = requests.get(url, headers=headers, params=params).json()
    records += body["data"]
    if not body["has_more"]:
        break
    params["page"] = body["next_page"]
```

The endpoint belongs to the Admin API, so the key must be an Admin API credential rather than a workspace key.